**How is thinking controlled on Claude 4.7 and later models?**

Two Claude API request fields work together on Claude 4.7 and later: a thinking type of `adaptive` and an effort level in `output_config.effort`.

```json
{
  "thinking": {"type": "adaptive"},
  "output_config": {"effort": "high"}
}
```

Code that still sends the type `enabled` is asking for extended thinking, which these models don't support. It receives a 400 `invalid_request_error` whose message opens with `"thinking.type.enabled" is not supported for this model.` Switching to adaptive thinking resolves the failure.